**Q: Someone told me I can shrink the Autonomous Coding Agent Demo from claude-quickstarts, and even have it build a different app, just by editing text files. True?**

That's true, and both files are in the demo's `prompts/` folder. By default, the initializer agent, which runs the first session, generates 200 features as test cases. The README of Anthropic's demo says that this figure is designed for comprehensive coverage. For a faster demo, modify `prompts/initializer_prompt.md`, the first session's prompt, to reduce the feature count, for example to 20-50 features.

Changing what gets built is a separate edit. `prompts/app_spec.txt` is the application specification, and editing it specifies a different application for the agents to build.